**Q: Our issuer shows `max_jwt_lifetime_seconds` of 7500 and nobody on the team typed that. Where did it come from, and is it right for Azure managed identities?**

The Claude Console's **Connect workload** wizard put it there. Its **Microsoft Entra** tile creates the federation issuer (the record of your tenant in Workload Identity Federation for the Claude API) with `7500`, and no field lets you change that during creation.

For managed identity workloads the value is too low, since Azure issues those tokens with up to 24 hours between `iat` and `exp`. After completing the wizard, open the **Issuers** tab on the Workload identity page, edit the issuer, and raise the value to `86400`. An update through the Admin API works too. Keep in mind that a leaked Entra token then stays exchangeable for longer.